An admin who regenerates the manifest XML for the Claude Office add-in and uploads it again without changing its version gets no warning that the new file was disregarded. According to Anthropic's claude-for-msft-365-install plugin, the re-upload is ignored silently because of how manifests are cached: the cache key is the combination of the `<Id>` element and the `<Version>` element. The service that caches manifests this way is Microsoft 365 Admin Center.